**Q: My scheduled task ran fine for weeks, and now Claude wants approval for the login again. I thought approving it once was permanent?**

It isn't permanent. When a scheduled task using Claude's cloud browser relies on a saved login set to "Always allow," your first approval usually covers later runs. Claude asks again if any of these happens:

- You edit the task.
- You edit the login.
- You log out of all devices.
- You haven't used Claude in about 45 days.

You can approve on the web, in Claude for Mac, or in Claude for iOS. Saved logins are a beta feature rolling out gradually on Pro, Max, and Ultra plans in the US.